# Decision guide: which allowlist entries does your Claude Code HIPAA rollout need?

Administrators preparing Claude Code for the HIPAA configuration, the Claude Enterprise setting for organizations with a Business Associate Agreement with Anthropic, can build a firewall allowlist by answering these questions. Every entry is a whole host over HTTPS on port 443, in addition to `api.anthropic.com` for Claude API requests.

| Question | Hosts to allow |
| :- | :- |
| What does sign-in and token refresh need? | `claude.ai`, `claude.com`, `platform.claude.com` |
| What does browser sign-in need? | `assets-proxy.anthropic.com`, `hcaptcha.com`, `*.hcaptcha.com`, `captcha.claudeusercontent.com`, `challenges.cloudflare.com`, and possibly more |
| Does the organization use single sign-on? | `sso.claude.com`, `api.workos.com` |
| Do the identity provider's single sign-on settings use `auth.workos.com`? | `auth.workos.com` |
| Is Claude Code installed with the native installer? | `downloads.claude.ai`, for the installer and its updates |
| Will developers use connectors from claude.ai? | `mcp-proxy.anthropic.com` |

Three situations call for hosts beyond this table. Installs through npm or Homebrew check separate hosts for updates. Optional features such as plugin installs have their own hosts. The Code tab and Cowork in Claude Desktop need additional ones as well.

The remaining decision concerns the proxy. Sending Claude Code traffic through a corporate HTTPS proxy doesn't cost a session its eligibility for the HIPAA configuration, on the condition that the proxy can reach the required hosts. If the proxy inspects TLS, set up custom CA certificates so that Claude Code trusts the proxy's certificate.